# Glossary: terms behind the Safety Cases API

**Enterprise Frontier Safeguards.** The Anthropic offering that the Safety Cases API falls under. It is in beta, and a customer uses it under its agreement with Anthropic. Examples of such agreements are the Internal use only terms, the Commercial Terms of Service, and the Service Specific Terms.

**Safety Case.** A case that Anthropic sends to an organization. The receiving team has 7 calendar days in total to notice the case, investigate it, and respond.

**Safety Cases API.** A beta part of the Compliance API. An organization's own tools call it to discover new Safety Cases, read the flagged messages, and submit the team's response.

**Flagged message.** A message that a Safety Case points to. Neither a Safety Case nor a Safety Notice ever holds the prompt or the response of that message. On Claude Platform, the caller gets an access token in order to read it.

**`read:compliance_review_cases`.** The Claude Platform scope for listing and reading Safety Cases and Safety Notices.

**`write:compliance_review_cases`.** The Claude Platform scope for responding to a Safety Case.

**`read:org_audit`.** A separate Claude Platform scope. Where the Safety Cases API is available, a key with it can read Safety Cases and Safety Notices under two limits: the records must belong to the key's own organization, and that organization must have a parent organization. In some organizations, such a key can read flagged messages as well.

**`read:compliance_user_data`.** Another Claude Platform scope whose keys can, in some organizations, read flagged messages. Among the keys that hold this scope or `read:org_audit`, some reach the flagged messages of every organization under their parent organization.